Sofia built a status dashboard for her fintech team that shows a green mark whenever a Claude workspace is listed on a trace collector. A colleague points out that one green workspace sends nothing to that collector.

The dashboard reads `BetaTelemetryDestinationWorkspace` entries, the objects that the Claude API's beta endpoint Add a Telemetry Destination Workspace returns. An entry says that a workspace is on the list of a telemetry destination, the target that receives spans (trace records). Its meaning depends on the type of that list. Under `include`, the destination covers the workspace. Under `exclude`, the destination covers every workspace except this one.

The colleague's workspace was on an `exclude` list. Sofia changes the dashboard to take the list type into account: listed under `include` shows as covered, and listed under `exclude` shows as not covered.